# Glossary: response signals in server-side fallback

With server-side fallback, a beta (`server-side-fallback-2026-07-01`) on the Claude API and on Claude Models on Google Cloud (Anthropic managed), one response can cover attempts by more than one model. These terms explain what happened to a request.

**`stop_details` and `usage.iterations`.** The two places to read when the final result is still a refusal. `usage.iterations` lists each model that ran, in order.

**`fallback_message` entry.** Evidence that a fallback model ran. On a refused response, it shows that the fallback model declined as well. This is the likeliest reason for a lasting refusal, and the remedy is to reword the request.

**`recommended_model`.** When a refused response names a model here, that model was rate limited or overloaded. Call it directly, or raise its rate limits.

**`fallback` block.** A block that gives the category of a refusal. Its `to.model` names the model that the request moved to. In a stream, the last such block is the one to read for the model name.

**`message_start`.** The stream event that names a model early. After a fallback partway through the stream it still shows the requested model, since it was sent before the switch.

**Sticky routing.** Routing that sends a turn straight to the fallback model. No model declined, so the response has no `fallback` block. The `fallback_message` entry is how to recognize such a turn.